**Does my plan use Fable by default in Claude Code?**

*I pay for a higher plan, so I assumed I'd automatically be on the top model.*

No plan or provider has a Fable model as its account-type default, so you have to choose one yourself. Claude Fable models are the most capable models available in Claude Code, and they suit tasks too large to finish in a single sitting. For Fable 5.2, which needs Claude Code v2.1.321 or later, run `/model fable` or launch with `claude --model fable`. In Claude apps gateway sessions, use `/model claude-fable-5-2`. For a long task, set a goal, which keeps Fable working toward the outcome you want.